A parser written for workspace responses can expect the same field names in channel responses. Both carry two timestamps (`created_at`, `updated_at`), the identifying fields `type`, `id` and `slack`, and a pair of objects named `settings` and `sources`. That pair is keyed alike, by `enabled`, `instructions`, `model`, `environment_id`, `guest_policy` and `reply_mode`. These are the Slack workspace and channel objects of the Claude Tag API, which configures Claude in Slack and is a beta that only Claude Enterprise organizations can use.